A language school runs its course platform on many subdomains, such as `eu.api.example.com` and `media.example.com`. One wildcard got Claude authenticated on all of them, but calls to plain `example.com` arrive without the token.

That result follows the matching rules for `allowed_hosts`, the field on a Claude Tag Bundle credential that lists which hosts receive it (Claude Tag API, beta, Claude Enterprise only). A plain entry like `api.example.com` matches that single host and nothing beneath it. A wildcard entry, `*.example.com`, reaches every host under `example.com`, however many levels deep, while leaving out `example.com` itself.

To cover both, the school lists two entries:

```python
allowed_hosts=["*.example.com", "example.com"]
```

On an update, this Python argument replaces the whole list, and the credential's secret must be sent with it because the credential now matches more requests.